A board chair at a retailer has signed off the AI budget but has never used the tools herself, and board meetings keep circling back to whether to spend more. Justin Spratt, Executive, AI Partnerships at Quantium, told Anthropic in a Q&A that Quantium's C-suite training masterclass, AI Executive Edge, came out of a pattern the Australian AI and data analytics firm kept seeing. The organizations moving fastest and getting the most economic value from AI had leaders using it for their own executive work, not just sponsoring it for others. In Spratt's view, real value appears when leaders take on the more advanced skills themselves and share them with their teams. He said the sessions move the conversation from "should we invest in AI?" to "where do we deploy this next quarter?"